An engineer runs a long-lived incident triage bot written in C#. Conversations pile up old tool output, and he wants to configure the trimming or condensing of that history. He also wants to point requests at a remote tool server by URL. None of the types he needs appear under his usual messages import.

The Anthropic C# SDK keeps types for the Claude API's beta endpoint in their own namespace:

```csharp
using Anthropic.Models.Beta.Messages;
```

`Anthropic.Models.Beta.Messages` holds the context-editing and compaction configs, which cover the history problem, and `BetaRequestMcpServerUrlDefinition`, which defines an MCP server by URL. It also contains the beta equivalents of everyday types: its own `MessageCreateParams`, `BetaMessage`, the `BetaTool*` classes and `Speed`. The bot sends requests built from these types through `client.Beta.Messages.*`.